An organization that wants its Claude Code sessions to run on compute it owns, rather than on Anthropic's infrastructure, gained a way to do so on Aug 6, 2026. On that date Anthropic announced a public beta that moves the sessions inside the organization's network. The feature is called self-hosted environments, and at announcement it was offered on Team and Enterprise plans.